An algebra teacher needs graphs whose tick marks sit on the lines, whose labels don't collide, and which come out at true size on paper.

For figures that have to be exact, Anthropic's `k12-lesson-differentiation` skill tells Claude to write and run a short Python script each time instead of drawing by hand in HTML. If the sandbox has matplotlib, Claude uses it, because it lays out axes, ticks, labels and charts and writes both formats:

```python
fig.savefig("figure.svg")
fig.savefig("figure.png")
```

Without matplotlib, Claude writes plain SVG from the standard library. Either way the figure is sized in inches, through `figsize` in matplotlib or at 96 px per inch in SVG, so that it prints at true size. A figure is drawn once and reused wherever it appears in the lesson's documents.